**Customizing keyboard shortcuts in Claude Code**

Keyboard shortcuts in Claude Code became customizable with release 2.1.18. Two abilities came with the change: bindings could be configured separately for each context, and users could create chord sequences. Anyone wanting to personalize their shortcuts in this terminal-based coding tool was told to begin by running the `/keybindings` command.